**Q: In plain terms, what problem does Claude's effort parameter solve?**

It lets one Claude model cover both thorough work and economical work. Effort tells the model how many tokens to spend when it responds, so you can trade response thoroughness against token efficiency without changing the model ID. Raise the level and Claude spends more tokens for more capability. Lower it and you accept some loss of capability in exchange for faster, cheaper responses. An application built on Claude Opus 5.6, for instance, could send simple requests at `low` and difficult coding problems at `high` while calling `claude-opus-5-6` both times. In the Messages API the level goes in `output_config.effort`, and it works only on models that support the parameter.